`/auth` is the OAuth callback route in the Zoom plugin's Hello World Zoom App. It first compares the returned `state` with the one in the session and answers 403 "Invalid state" if they differ. When they match, it POSTs to `https://zoom.us/oauth/token`, authenticating with a Basic header made from the base64-encoded `client_id:client_secret`.

```javascript
const tokenResponse = await axios.post('https://zoom.us/oauth/token', null, {
  params: {
    grant_type: 'authorization_code',
    code,
    redirect_uri: process.env.ZOOM_APP_REDIRECT_URI,
    code_verifier: req.session.codeVerifier
  },
  headers: {
    'Authorization': 'Basic ' + Buffer.from(
      `${process.env.ZOOM_APP_CLIENT_ID}:${process.env.ZOOM_APP_CLIENT_SECRET}`
    ).toString('base64')
  }
});
```